The Escalation table in the practice profile template of Anthropic's privacy-legal plugin (claude-for-legal repository) has two rows whose "When" column reads "Always". Regulator contact goes immediately to the general counsel (GC) and the user. A suspected breach goes immediately to Security, the user and the GC. Neither row names anyone in the "Handle at" column, which shows only a dash.